**Who does the filtering between roster and chat query?**

You do. The Claude Compliance API first provides user lists for one organization or several. Your own external records then decide which of those people to keep. Finally, the `user_...` IDs that survive are passed into the API's chat and project queries. This list, filter, and query sequence is the typical eDiscovery flow.